**Q: x values map back fine, y values land slightly high. I divide by 1456x840 for a 1920x1080 screenshot on a pre-4.7 Claude model. Bug?**

Yes: 840 is the padded height. On standard-tier models (those before Claude 4.7) that screenshot is resized to 1456x819, and Claude then pads the bottom and right to a multiple of 28. Always divide by the resized size, after clamping:

```python
x = min(max(x, 0), resized_width)
y = min(max(y, 0), resized_height)
x_original = x * original_width / resized_width
y_original = y * original_height / resized_height
```

With y = 400, dividing by 819 gives about 527, while 840 gives about 514. Your x looked right because 1456 is already a multiple of 28. Leave the padding to Claude, and compute the resized size from the limits of the model you called.